**Newest features now, or a week behind**

Two colleagues disagree. Kenji, a prototyper, wants support for a new model the day it ships. Adaeze, who is finishing a release, would rather trail a little and avoid a bad build.

Claude Code serves both through the `autoUpdatesChannel` setting, which decides the release channel that auto-updates and `claude update` follow. Kenji needs to do nothing: `"latest"` is the default, and it brings new features, new model support included, as soon as they are released. Adaeze chooses `"stable"`, a version that is typically around one week old and that skips releases with major regressions:

```json
{
  "autoUpdatesChannel": "stable"
}
```

On a native installation, stable can move her to an older version unless she pins `minimumVersion`. The setting does not pick the channel for Homebrew, apt, dnf or apk installations, which use the cask name or the repository.